**I turned on "Keep only your organization ID and restrictions on disk" in the Enterprise Admin Console. That means no diagnostics leave our machines, correct?**

Not quite: the switch stops one part of them. On Claude Desktop 2.7032.0 and later, in a third-party (3P) deployment configured through the console, **Keep only your organization ID and restrictions on disk** stops the app's crash reports, and it does so even while `disableEssentialTelemetry` is `false`. Essential telemetry has two other parts, error stack traces and performance timings, and those still leave the device as long as `disableEssentialTelemetry` remains `false`. In a console deployment, you turn the telemetry categories on and off on the **Telemetry & updates** page.